**`headers` and `headersHelper` scope in Claude Desktop's `managedMcpServers`**

Entries in `managedMcpServers`, the Claude Desktop managed configuration key for MCP servers, can carry `headers` and a `headersHelper`. The v18.35363.2 release entry (2026-12-04), which also covers 18.35363.0, restricted where an entry's `headers` and `headersHelper` output go: only to the scheme, host and port of that entry's `url`. If a sign-in address elsewhere needs those headers, administrators should act before computers update, either by serving that address at the same scheme, host and port, or by exempting it at their gateway.